A developer who needs to know what data a Zoom RTMS stream carries, whether audio, video, transcript, chat or screen share, can find the formats documented in one place. The partner-built Zoom plugin for Claude, which helps plan, build and debug Zoom integrations, has an RTMS skill with a reference covering them. That file lives in the anthropics/knowledge-work-plugins repository on GitHub at `partner-built/zoom-plugin/skills/rtms/references/media-types.md`.